**Speed is one thing, but how do I measure whether the intent.md files people write with Claude hold up later? I don't want to just count submissions.**

Measure the survival rate, the lagging indicator that Anthropic's AI-native SDLC playbook defines for capturing intent. It is the share of intent.md files, the Markdown proto-specs that begin development, that the product owner accepts into Stage 2: Design instead of closing. The decision is already on record, either as the merge of the artifact or as the closed review.

Add a second count alongside it: the number of changes made to an intent.md after the first spec.md commit for the same change.